For a company whose permissions are already defined in Google Cloud IAM and whose purchases go through Google Cloud Marketplace, October 22, 2026 brought a way to use Claude under both. Requests went through the company's Google Cloud project to the Claude API, which Anthropic itself operated. The offering's name was Claude Models on Google Cloud (Anthropic managed).